**Two families of identifiers in a Python AKS client for Claude**

A program that calls the Claude API from Azure Kubernetes Service (AKS) with Entra Workload Identity handles IDs from two systems: Azure and Anthropic.

Azure's IDs appear in the request for a Microsoft Entra token. The caller is the managed identity, whose client ID the webhook injects as `AZURE_CLIENT_ID`. The addressee is the app registration representing the Claude API audience, whose client ID fills `<APP_ID>` in the scope. Both are client IDs, and neither can replace the other. Anthropic's IDs appear in the `WorkloadIdentityCredentials` object:

```python
import os
from pathlib import Path

import anthropic
import requests
from anthropic import WorkloadIdentityCredentials


def fetch_entra_token_via_federation() -> str:
    response = requests.post(
        f"https://login.microsoftonline.com/{os.environ['AZURE_TENANT_ID']}/oauth2/v2.0/token",
        data={
            "client_id": os.environ["AZURE_CLIENT_ID"],
            "grant_type": "client_credentials",
            "scope": "api://<APP_ID>/.default",
            "client_assertion_type": "urn:ietf:params:oauth:client-assertion-type:jwt-bearer",
            "client_assertion": Path(os.environ["AZURE_FEDERATED_TOKEN_FILE"]).read_text(),
        },
        timeout=5,
    )
    response.raise_for_status()
    return response.json()["access_token"]


client = anthropic.Anthropic(
    credentials=WorkloadIdentityCredentials(
        identity_token_provider=fetch_entra_token_via_federation,
        federation_rule_id=os.environ["ANTHROPIC_FEDERATION_RULE_ID"],
        organization_id=os.environ["ANTHROPIC_ORGANIZATION_ID"],
        service_account_id=os.environ["ANTHROPIC_SERVICE_ACCOUNT_ID"],
        workspace_id=os.environ.get("ANTHROPIC_WORKSPACE_ID"),
    ),
)

message = client.messages.create(
    model="claude-opus-5-6",
    max_tokens=1024,
    messages=[{"role": "user", "content": "Hello from Azure"}],
)
```

The client names a federation rule, the Anthropic record that matches claims in the Entra token and targets a service account. That rule points to other Anthropic resources by prefixed ID. Its `issuer_id` looks like `fdis_...` and refers to the federation issuer, the record of the Entra tenant. Its `target` combines `"type": "service_account"` with a `service_account_id` of the form `svac_...`, and its `workspace_id` has the form `wrkspc_...`. An example rule called `azure-inference-worker` also sets `"oauth_scope": "workspace:developer"`. The code above passes rule, organization, service account, and workspace IDs, while the issuer ID appears in the rule.